`client.messages.stream` in the Anthropic Python SDK opens a stream of events that a `for` loop can read. With summarized thinking requested from Claude Opus 5.6, the loop below prints the block type as a label at each `content_block_start`, then prints the thinking summary and the answer from `content_block_delta` events.

```python
client = anthropic.Anthropic()
prompt = "A $120 jacket is 25% off. What do I pay?"

with client.messages.stream(
    model="claude-opus-5-6",
    max_tokens=16000,
    thinking={"type": "adaptive", "display": "summarized"},
    messages=[{"role": "user", "content": prompt}],
) as stream:
    for event in stream:
        match event.type:
            case "content_block_start":
                print(f"\n[{event.content_block.type}]")
            case "content_block_delta":
                delta = event.delta
                match delta.type:
                    case "thinking_delta":
                        print(delta.thinking, end="", flush=True)
                    case "text_delta":
                        print(delta.text, end="", flush=True)
```